A freelance designer has finished her contract with a game studio, and the studio's technical producer needs to take her out of the project's access group while leaving everyone else in it.

Remove RBAC Group Member, a beta organization endpoint of the Claude API, removes a User from an RBAC Group. It uses the DELETE method, and its path carries two IDs, one for the group and one for the person:

```
DELETE /v1/organizations/rbac_groups/{rbac_group_id}/members/{user_id}
```

The producer fills `{rbac_group_id}` with the project group's ID and `{user_id}` with the designer's ID, so the request names exactly who leaves which group.

There is an exception to keep in mind. Groups with source type `"scim"` are provisioned by an identity provider, and their membership cannot be modified via the API. If the project group is one of those, this DELETE request is not a way to remove the designer.